The policy-lookup skill belongs to the human-resources plugin in Anthropic's GitHub repository anthropics/knowledge-work-plugins, where its file is `human-resources/skills/policy-lookup/SKILL.md`. Its job is to find company policies and explain them in plain language. It answers employee questions about policies, benefits and procedures, and it draws on one of two kinds of material: knowledge bases that have been connected, or handbook content that the user provides.